Each evening, the owner of a houseplant-care chatbot built on Claude pastes five questions into the chat window, skims the replies and decides whether the latest prompt edit helped. She now wants Claude to take over the tuning through the `/claude-api hillclimb` flow, which repeats a loop: run an eval, read the failures, change something in the codebase, run again.

Her evening ritual does not meet the flow's first hard prerequisite, which is a runnable eval script. That means something launched from the command line that exercises the chatbot against a fixed set of prompts and prints a score. The flow asks for the exact command and for the place where the script writes its per-case results. Those per-case results are needed because the loop depends on reading individual failures, and the fixed prompts let one round's score be compared with the next.